Timing logs for a Claude API agent sometimes show that the seconds go to a database query or an outside service and not to the model. A query that repeats can be served from cached results, a call that hangs can be cut short with a timeout, and a slow step can leave the critical path (the steps that determine when the task ends) if the task permits. These three fixes make up the lever of making slow tools faster.